`/video_management/channels/{channelId}/permissions` is the one path behind all four operations of the Permissions tag in the Zoom Video Management API. According to the reference file in the Zoom plugin for Claude, the HTTP method selects the task for the channel named by `{channelId}`: GET lists permissions, POST creates them, PATCH updates them and DELETE deletes them.

```
GET    /video_management/channels/{channelId}/permissions   listChannelPermissions
POST   /video_management/channels/{channelId}/permissions   createChannelPermissions
PATCH  /video_management/channels/{channelId}/permissions   updateChannelPermissions
DELETE /video_management/channels/{channelId}/permissions   DeleteChannelPermissions
```